Wei, an engineering manager, used to see her developers' names on code that Claude wrote when they asked for it in Slack. This week the changes show a different author, and she wonders whether someone's account link broke.

Nothing is broken. Her workspace moved from the earlier Claude in Slack to Claude Tag, where code work in channels is authored by the Claude GitHub App rather than as the user who made the request. This follows from the identity change: the earlier app acted through each person's linked claude.ai account, while Claude Tag acts as one agent for the team.

Repository access changes too. GitHub repositories don't carry over from individual users' linked accounts, so code requests in a switched channel have nothing to clone until an admin sets up GitHub access for Claude Tag.